**`arm: both`**

Setting `arm: both` in a grader's frontmatter makes Claude Code's `claude plugin eval` score that grader in the with-arm (plugin loaded) and in the without-arm (plugin absent). This overrides the usual two-arm exclusion of `tool_used` graders on `Skill`. It is the right setting for a "must not invoke the skill" check with `min: 0` and `max: 0`:

```markdown
---
type: tool_used
tool: Skill
input_match: '"skill"\s*:\s*"(?:[\w-]+:)?your-skill-name"'
min: 0
max: 0
arm: both
---
```